# Worked Example: Revising a Vague Draft

An analyst's draft earnings update is headlined "Q3 Results Analysis" and opens by calling revenue "strong". Checked against the best-practices guide of the earnings-analysis skill (earnings-reviewer plugin, Anthropic's anthropics/financial-services repository), it needs five revisions.

**Headline.** The guide lists this exact wording as a bad example because it has no company name and no view. Its good examples supply company, quarter, driver and view, as in "Apple Q1 FY24: Services Beat, iPhone Miss - Mixed Quarter, Lowering PT to $185", where PT means price target.

**Lead.** The opening should say whether results beat or missed and which way estimates are moving. In the guide's words, "Strong" means nothing, while "$150M beat on $1.2B revenue" is clear. The revised text then explains why results differed from expectations.

**Metrics.** The analyst covers revenue, EPS (earnings per share) and margins with year-over-year comparisons, adding quarter-over-quarter comparisons where relevant. Segment, geographic or product breakdowns follow, along with operating metrics such as customers, ARPU (average revenue per user) and units.

**Charts.** The report needs 8-12 charts embedded throughout, focused on quarterly trends and highlighting beats, misses and revisions. The guide rates quarterly progression charts as the most valuable. Each has a "Figure X - [Title]" caption above it and a "Source: [Source]" line beneath.

**Citations.** Under the mandatory citations checklist, no number goes unsourced. Figures cite a document name and date, tables cite a document, page or slide numbers appear where applicable, and any management quote names its speaker and document.